Claude Platform on AWS and Amazon Bedrock (bedrock-runtime) both support Enterprise Frontier Safeguards (EFS) for customer traffic in beta on the Messages API, yet their model lists differ. EFS lets the company or its customer hold the bucket for safety data. Claude Platform on AWS shows "All models". Amazon Bedrock (bedrock-runtime) shows three: Claude Fable 5.2, Claude Fable 5.1 and Claude Fable 5, without any Opus, Sonnet or Haiku model.